# Interactive menu or `--subset`: two ways to choose samples

A GEO study can mix data types and read layouts. GSE110004, the example study used by the nextflow-development skill in Anthropic's bio-research plugin, has 42 paired-end RNA-Seq samples (~87.4 GB) and 7 single-end ones (~4.5 GB). The skill's `sra_geo_fetch.py download` command offers two ways to pick among such groups.

**Interactive mode.** The skill's GEO/SRA acquisition guide recommends the `-i` (`--interactive`) flag when a study has multiple data types:

```bash
python scripts/sra_geo_fetch.py download GSE110004 -o ./fastq -i
```

The script prints a numbered menu. Each entry shows the group's sample count, its range of GSM sample identifiers and its size. For GSE110004, [1] is RNA-Seq (paired), [2] is RNA-Seq (single), and [0] downloads all 49 samples.

**Direct selection.** The non-interactive route is to inspect the groups first and then name one with `-s` (`--subset`):

```bash
python scripts/sra_geo_fetch.py groups GSE110004

python scripts/sra_geo_fetch.py download GSE110004 -o ./fastq \
    --subset "RNA-Seq:PAIRED" --parallel 6
```

This fetches only the paired-end RNA-Seq data, six downloads at a time.

**What the two share.** Both need `-o` (`--output`), the only required option. The `download` command runs 4 parallel downloads unless `-p` (`--parallel`) changes that, and uses a 600-second timeout unless `-t` (`--timeout`) sets another value. Existing files are skipped automatically, which means an interrupted download is continued simply by repeating the command.